# Review notes: a Helm runbook for changing an MCP tunnel's certificate option

A teammate drafted a runbook for a Claude Enterprise MCP tunnel that has one default Helm install named `mcp-tunnel`. The goal is to move to a different certificate option. These comments came back in review.

**"Edit the running install to use the new option."** The change is made by replacement. Stand up a second install with the new option, and remove the first one once the second passes the setup page's tool call test.

**"Reuse the name `mcp-tunnel` and the current directory."** Choose another install name and carry it through each step and command for the second install. Work from a new directory too, or the first install's files get overwritten.

**"Copy only the certificate steps from the Helm setup."** Run the whole Helm setup, start to end, as another install of an existing tunnel.

**"Give the new install two replicas, like the old one."** The default install already accounts for two tunnel clients (pods and hosts), and a total above three can get one refused. Set `gateway.replicaCount` to `1` for the overlap. After the first install is gone, the runbook may raise the count to the first install's value and apply the change.

**"Remove the old install from the new directory."** The first install is removed with its own name and its own directory. Add that an Owner revokes its certificate authority (CA) at that point, provided nothing else uses it.

**Missing for mixed deployments.** If Docker Compose hosts were ever added, they remain on the first install's CA. Each has to be removed under its own name and directory and added again from the second install.